**Migrating our gateway config from `bedrock-invoke` to `anthropic-messages`. Can I keep the URL pattern and change only `format`?**

Replace the whole `gateway` block. Under `format: anthropic-messages`, a self-hosted Claude Managed Agents server expects `inference.gateway.url` to be the complete URL of the gateway's Messages route. It has no `{model}` placeholder, unlike the `/invoke` route that you used before.

```yaml
inference:
  gateway:
    url: "https://llm-gateway.example.com/v1/messages"
    format: anthropic-messages
    model_map:
      claude-opus-5-6: "corp-claude-opus"
      claude-sonnet-5: "corp-claude-sonnet"
```

Review `model_map` too. Its values can be the gateway's own IDs, such as `"corp-claude-opus"` for `claude-opus-5-6`. Quote each value, keep an entry for every model that agents can name, and leave `inference.provider` set to `gateway`.